Jaime DeLanghe, Slack's Chief Product Officer, told Anthropic that she has many research papers from Slack's early days showing that conversation doesn't actually turn into knowledge. In her words, it is a lot of stuff that "just hangs out there and people still have to repeat themselves." Anthropic's article on Slack's human-agent teams calls workplace conversation the "exhaust" of people working together and says that making sense of it wasn't humanly possible and is now an agent's job.